For a PDF that has fillable form fields, Anthropic's example Agent Skill on Claude Platform needs those fields saved in a JSON file. The instruction file `pdf/forms.md` gives Claude a command to execute from its directory:

```bash
python ./extract_fields.py <input.pdf> <fields.json>
```

The Python script behind it imports `PdfReader` from pypdf, reads the PDF and writes the fields with `json.dump`. If `len(sys.argv) != 3`, it prints a usage message and calls `sys.exit(1)`. The relative path in the command refers to the bundled file `pdf/extract_fields.py`.